**Why the first content block may not hold Claude's answer**

A response from `claude-opus-5-5` may start with a thinking block, placed ahead of the text. Python code that assumes the answer is always the first item of `response.content` can therefore pick the wrong block. The fix with the Anthropic Python SDK is to read blocks by type instead of by position:

```python
from anthropic import Anthropic

client = Anthropic()
response = client.messages.create(
    model="claude-opus-5-5",
    max_tokens=2048,
    messages=[{"role": "user", "content": [{"type": "text", "text": "Hello"}]}],
)
text = "".join(block.text for block in response.content if block.type == "text")
```

The Claude Cookbook's vision best-practices notebook wraps that last expression in a function called `get_response_text`.